**How to establish the baseline in Default Attack Surface Reduction**

Before looking for anything to gate, stage 1 of the attack-surface-analysis skill in the Claude Security plugin for Claude Code has Claude establish a baseline. This stage, called Default Attack Surface Reduction, is first in its pipeline and receives no handoff. All of the work is done without building or running the target, and the internet is off limits for any reason.

1. **Use the local checkout.** The target's code is the checkout named in the starting instructions. No other code is fetched.
2. **Record the pin.** The starting instructions give a pin, and Claude writes it down, because every reachability claim made later is relative to it.
3. **Read the defaults from the code.** What the default configuration enables is determined from the code that sets those defaults. Changelogs and docs are not trusted for this. When a changelog says "not enabled by default", it expresses configuration intent and says nothing reliable about reachability.
4. **Inventory the entry points.** The list covers network listeners together with their pre-auth message handlers, entry files, exposed endpoints and any bundled tools.
5. **Inventory what is used.** By reading the code, Claude works out what a default install actually exercises.

Comparing the last two inventories produces the stage's working material. Whatever lies in the gap between "reachable by default" and "used by default" is the candidate set, the code that later steps examine for gating.

A bug may come to light while Claude reads handlers and endpoints for these inventories. The stage treats such a finding as a byproduct, since it is not a bug-hunting stage and its purpose is to reduce what an attacker can reach.